**Where does the auth token go when I add an MCP server to a Managed Agents agent?**

*I expected a token field next to the server URL in the agent definition, but I can't find one.*

You don't supply tokens when creating the agent. Claude Managed Agents (beta) divides Model Context Protocol (MCP) setup into two steps. Agent creation declares each server by name and URL. Session creation then provides authentication by pointing to a vault, a collection of credentials you register once and reference by ID. In Python:

```python
session = client.beta.sessions.create(
    agent=agent.id,
    environment_id=environment.id,
    vault_ids=[vault.id],
)
```

The split has two benefits. Reusable agent definitions stay free of secrets, and every session can authenticate with credentials of its own.